**Our Python app is pinned to a 1.x release of `anthropic`, and we've been told to target Claude API version `2026-10-21`. What has to change?**

The pin has to change. Release 2.0.0 of the Anthropic Python SDK is the first one whose requests use `2026-10-21`, so your application adopts that API version when you upgrade the `anthropic` package to major version 2. Picking up a later 1.x release won't do it, because the SDK sends requests with the API version that was current when its major version came out. Anthropic has a guide called "Migrating to API version 2026-10-21" that covers the upgrade. After deploying, check which release your code loaded:

```python
import anthropic

print(anthropic.__version__)
```